**Where a project's coding standards go for Claude Code**

A developer who wants Claude Code to follow the project's coding standards, understand its architecture and respect its workflows needs a place to state those rules. Such instructions are authored by the developer, not by the model, and are committed to source control. In Claude Code that place is a CLAUDE.md file, the user-written form of memory. Its counterpart, auto memory, is reserved for notes that Claude produces on its own.